**Adding a second Google Cloud project for Claude. We did the account setup months ago, so will the new project just join our existing Anthropic organization?**

No. On Claude Models on Google Cloud (Anthropic managed), each Google Cloud project has its own Anthropic organization, so the second project comes with a separate one. You repeat the account setup in the new project, starting from step 2, which is enabling the services. The same holds for a third or fourth project.

A separate project is the way to keep certain resources out of reach of particular people or services on this platform. Identity and access management (IAM) roles apply to every workspace in a project, and workspaces within a project don't limit who can read, use or manage resources.